To save setup time, a backend developer at a property-management firm plans to let his agent's transcript storage reuse the database connections of his web handlers, some of which hold a connection through long reports. He has also not thought about old rows.

He is using the reference Postgres `SessionStore` adapter from the Claude Agent SDK for TypeScript examples, which stores session transcripts through the `pg` client. Two changes belong in his plan before production.

First, the adapter's `pg.Pool` (the connection pool) should be sized for the expected number of concurrent sessions, and it should not be shared with request-handler code that holds connections. His report handlers are exactly that kind of code, so the store gets a separate pool.

Second, the table grows unbounded, so he adds a retention job along the lines of `DELETE WHERE created_at < ...`. The adapter itself is reference code, not maintained as production code.